An IT administrator at an architecture firm on the Claude Team plan is asked to pause all chat sharing while leadership writes a policy. He needs to know where the switch is and what flipping it will undo.

On Claude Team and Enterprise plans, admins manage this in Organization settings > Data and privacy, in the Sharing section. The setting Share chats turns chat sharing on or off for the whole organization. Two other settings sit below it, Share chats with everyone in your organization and Share chats externally, and both apply only while Share chats is on.

The pause has a lasting side effect. Turning off Share chats also turns off Share chats externally, and people outside the organization don't get their access back. If clients are currently viewing shared chats, he should warn the project teams first.